**Where a Bash hook finds the pending command in Claude Code**

To decide whether a shell command contains a secret, a hook that runs before a Bash call in Claude Code (a PreToolUse hook) has to inspect the command text. That text arrives in the hook's JSON input, under `tool_input.command`. The `redact-secrets.sh` example, which depends on `jq`, checks it with this condition:

```
.tool_input.command // "" | test("sk_live_\\w+")
```

A match on `sk_live_\w+` makes the script print a JSON decision with a rewritten command. Commands without such a key fall to the script's `else empty end` branch, where jq's `empty` emits nothing at all.